**Q: Writing an MCP server. Which responses need cache hints? Optional, I assume?**

They're mandatory for six operations. Under version 2026-07-28 of the Model Context Protocol (MCP) specification, a server MUST include caching hints (the `ttlMs` and `cacheScope` fields) on results with `resultType: "complete"` returned by:

- `server/discover`
- `tools/list`
- `prompts/list`
- `resources/list`
- `resources/templates/list`
- `resources/read`

The result type matters as much as the method. Interim results with `resultType: "input_required"`, which belong to the multi round-trip requests mechanism, are not cacheable and carry no caching hints. Leave the hints off those interim results even when they come from one of the operations listed above.